**No amount or payee parameter on a Claude refund tool (Python)**

How much to refund and whom to pay are facts that your application already holds, so Claude's tool call has no need to carry them. Look both up in your record of the refund, and make sure that a repeated call for the same refund doesn't pay again. On Claude Platform, the `issue_refund` pattern for async tools reflects this in its Python signature, which accepts nothing but an ID:

```python
def issue_refund(refund_id: str) -> dict[str, str]:
    ...
```

The function should also refuse any ID that has no approval on record.